For a PIA REQUIRED or DPIA MANDATORY result, the use-case-triage skill in the privacy-legal plugin of Anthropic's claude-for-legal repository has Claude list conditions to meet before proceeding. The table has three columns: Requirement, Owner and Done?, the last holding a checkbox. Its example rows are a Privacy Impact Assessment in full DPIA (data protection impact assessment) format, a legitimate interest assessment, consultation with the DPO (data protection officer), a vendor DPA (data processing agreement), a privacy policy update before launch, a consent mechanism built and tested, and a data subject rights process covering the new data category.